# Design note: what the MCP Events Extension borrows, makes optional and consolidates

SEP-3415 (created 2026-10-05, status Final) defines event subscriptions for MCP. This note describes the design as accepted; the current specification may differ.

**Borrowed: the webhook wire format.** Deliveries follow a profile of Standard Webhooks. Receivers see `webhook-id`, `webhook-timestamp` and `webhook-signature`; signatures are `v1,` HMACs over `whsec_` secrets, with multi-signature rotation. Most languages have ready-made verifiers. The dependency on an outside community specification was accepted because that specification is small, stable and can be pinned.

**Optional: server identity.** Standard Webhooks also defines asymmetric signatures (`v1a,`). A gateway that admits only known servers needs asymmetric signing, since a secret shared with the endpoint cannot show which server signed. Making it mandatory would force key management on simple and serverless servers, so it stays optional. The key must come from an origin the client already authenticates; a key carried by the delivery would turn the allowlist into trust-on-first-use.

**Flexible: how an endpoint is verified.** Verification before delivery is mandatory, but the runtime handshake is not the only route. Allowlist, out-of-band and well-known paths serve receivers that find it awkward, such as apps registered through a dashboard and gateways that can prove they control their origin.

**Consolidated: errors.** An earlier draft had seven event-scoped codes, among them `EventNotFound`, `TooManySubscriptions`, `EndpointVerificationFailed` and `SubscriptionNotFound`. The proposal replaced them with five general-purpose codes whose specifics sit in a typed `data` discriminator, next to the base `InvalidParams`, which absorbs static request errors. The shared error range stays uncluttered, and later SEPs can reuse the codes. The proposal left open whether new codes should be allocated at all or folded into `InvalidParams`.